**Should I add recovery code that creates a fresh session whenever `auto` rejects a call as high-risk? Using Claude Managed Agents.**

You don't need it, because the session **keeps running** after such a denial. The `auto` permission policy has the server evaluate every tool call, and a call it rates high-risk is simply not executed. In place of the tool's output, the agent receives an error tool result with `is_error: true` and this text, with the tool's name filled in:

```
Permission to use {tool_name} has been denied.
```

The denial applies to that call, and the session carries on from there. Your client has nothing to answer, and it cannot override the server's denial.